**Q: When exactly should my Zoom RTMS pipeline begin processing media?**

Only after an RTMS lifecycle start event arrives. The Zoom plugin's RTMS 5-Minute Preflight Runbook, in anthropics/knowledge-work-plugins, lists three such events:

- `meeting.rtms_started`
- `webinar.rtms_started`
- `session.rtms_started`

Stop events work in the other direction and should deactivate the pipeline. The runbook treats this as an event-triggered kickoff, and it gives a simple diagnostic: if your code starts handling media before the lifecycle start event, your session gating is wrong. Session gating here means the logic that lets media be processed only while a session is active, between its start event and its stop event.